**Chat Files in the Claude Compliance API**

The Claude Compliance API exposes files referenced in chat messages through a resource called Files. Each file is addressed by its `claude_file_id`, and three endpoints act on it:

```
GET    /v1/compliance/apps/chats/files/{claude_file_id}
DELETE /v1/compliance/apps/chats/files/{claude_file_id}
GET    /v1/compliance/apps/chats/files/{claude_file_id}/content
```

Two of these share a path and differ only in the HTTP method. The third adds the suffix `/content`.

A GET request on the bare path retrieves metadata, meaning a description of the file without the file itself. Nothing is downloaded by this call. The description arrives as a `FileRetrieveResponse` object with nine fields. `id` holds the file ID, `created_at` is the creation timestamp in date-time format, and `filename` is the display name, which is null if none was set. The remaining six are `claude_chat_ids`, `message_ids`, `md5`, `mime_type`, `size_bytes` and `purview_sensitivity_labels`.

The bytes come from the sibling endpoint. A GET request on the path ending in `/content` downloads the binary content of a file referenced in chat messages. A client that wants both the description and the contents therefore makes two requests with the same `claude_file_id`.

A DELETE request on the bare path removes the specific file permanently. The operation is destructive and cannot be undone, which separates it from the two GET endpoints, both of which retrieve something about the file or from it.